Claude Fable 5 can spend many minutes on one request when the task is hard and a higher effort setting is in use. Effort is the control that trades intelligence against latency and cost. Three parts of an application need changes before it moves to this model: the timeouts configured in the client, the streaming setup, and the progress indicators that users see while a response is being produced. All three adjustments belong ahead of the migration.